**Q: A knockoff copies the shape of our product. We hold a design patent, but is there another angle we should be thinking about too?**

Usually there is: trade dress. The infringement-triage skill in the ip-legal plugin of Anthropic's claude-for-legal repository notes that the same ornamental-shape facts are usually also a trade dress question under Lanham Act §43(a), 15 U.S.C. §1125(a). Product configuration trade dress requires secondary meaning, per *Wal-Mart Stores, Inc. v. Samara Bros., Inc.*, 529 U.S. 205 (2000). It must also be non-functional, per *TrafFix Devices, Inc. v. Marketing Displays, Inc.*, 532 U.S. 23 (2001). The skill tells Claude to flag trade dress as a parallel track to the design patent analysis, because the tests are different but the evidence overlaps.